A security architect is drawing a boundary diagram for Claude for Government. He has drawn a box for the local virtual machine that Claude Desktop uses as a sandbox, and he has put every component inside it, including web page retrieval and connections to other services.

The diagram needs two boxes on the user's device. The virtual machine holds the shell commands and model-written code that Claude runs in Chat and Cowork. The Claude Desktop application itself, outside that virtual machine, runs four other components: the agent loop, the built-in file tools, web fetch and the connector client.

So when Claude fetches a web page or uses a built-in file tool during a Cowork session, that work happens in the application on the device. When it runs a shell command in the same session, that command executes in the virtual machine. He moves the four components to the application box.